**Q: What inputs should I feed my tools in the MCP Inspector? And is it OK to try the one that actually books things?**

Begin with something a real user would ask, such as a room for six people at 10 a.m. Send the inputs Claude would choose for that request; for a `find_available_rooms` tool, that could be `day=2027-03-02`, `hour=10` and `people=6`. Then read the result and ask whether it gives Claude what it needs to answer the person. Do this for each tool on the MCP server.

Test the booking tool as well, with one precaution: point your MCP server at test data before you call any tool that changes data, such as `book_room`.